Seeing proposed edits first lets you decide whether you agree before Claude touches your file. For a file of experiments, ask Claude for a table with the old experiment, the new experiment and the reason for the change. Once you accept the proposals, tell Claude to go ahead and update the file. This review-then-update order closes lesson 15 of AI Fluency for Scientists, a beta course on Claude Academy.